Amara orchestrates several agents that hand work to one another. She wrote custom tools so they can drop a result onto a server and remove it later, and she wonders whether anyone is standardizing those two actions.

An existing Model Context Protocol (MCP) proposal covers them. SEP-2571, "Resource Submission for Agent Coordination", proposes two methods on MCP Resources, the primitive that addresses content by URI:

- `resources/create`
- `resources/delete`

The MCP Filesystems Working Group names taking up SEP-2571 with its author as its first act, because the proposal already covers create and delete, both of which are in the group's scope. The methods are proposed rather than adopted: in the charter last changed 2026-10-27, SEP-2571 was still open and this work item had the status "Ideating".